Better and more consistent outcomes for a team are the reason Anthropic gives for using plugins with Claude. The argument is that users can spell out their preferred way of working, the tools and data Claude should draw from, the handling of critical workflows and the slash commands on offer. This reasoning appears under the heading "Why Plugins" in the README of the GitHub repository anthropics/knowledge-work-plugins.